**Q: What happens if I type `/model` with the name of a model my org has blocked? Does Claude Code swap in something else?**

Claude Code rejects the command, and your session stays on its current model. The wording tells you where the block comes from.

For a model disabled in the claude.ai admin console:

```text
Model '<name>' is restricted by your organization's settings. Run /model to choose a different model.
```

For a model excluded by managed settings, through an `availableModels` allowlist or a `deniedModels` list:

```text
Model '<name>' is not available. Your organization restricts model selection.
```

Family aliases such as `opus` work differently: `/model <alias>` is rejected only when every version of that family is restricted.